**Q: Do I have to paste my Claude API key into the Python client constructor? I really don't want it ending up in git.**

No. The Anthropic Python SDK client looks in the `ANTHROPIC_API_KEY` environment variable by default, so you can leave out the `api_key` argument:

```python
from anthropic import Anthropic

client = Anthropic()
```

Writing `api_key=os.environ.get("ANTHROPIC_API_KEY")` only spells out that default. To keep the key out of source control, consider the python-dotenv package. Put the key in a `.env` file, load that file with python-dotenv, and don't commit it:

```bash
ANTHROPIC_API_KEY="my-anthropic-api-key"
```